**Can one member of a browsing toolset hold the cache marker?**

It cannot. A developer might try to set a prompt cache breakpoint partway through a toolset by writing `cache_control` into one member's `configs` entry, but the Claude API does not accept it in that position. The reason is that the members are loaded together as a single definition. For a request that includes browser use, `cache_control: {"type": "ephemeral"}` has to go one level up, on the browser use toolset entry.